**Guarding where policy and sign-in come from**

Nine environment variables in Claude Code can relocate the place policy and sign-in are read from or change how the tiers of policy compose. The last three choose the server that sign-in goes to. In full, they are `CLAUDE_CODE_MANAGED_SETTINGS_PATH`, `CLAUDE_CODE_REMOTE_SETTINGS_PATH`, `CLAUDE_CODE_MOCK_REMOTE_SETTINGS`, `CLAUDE_CODE_DISABLE_ADMIN_ENV_UNION`, `CLAUDE_CONFIG_DIR`, `CLAUDE_SECURESTORAGE_CONFIG_DIR`, `USE_LOCAL_OAUTH`, `USE_STAGING_OAUTH` and `CLAUDE_LOCAL_OAUTH_API_BASE`. All nine are pinned at all times and on every build, meaning that a person's installed plugin cannot set or unset them. The mod that pins them is sec-default.